A teacher who changes a science lesson is told which 2–3 parts it depends on. The plan names each as a noun phrase and briefly justifies it in terms of three-dimensional learning, which combines a Science and Engineering Practice, a Disciplinary Core Idea and a Crosscutting Concept. One entry is the central model, diagram or data display, explained in a single sentence. In Anthropic's `k12-lesson-plan-creation` skill, this list follows the exit ticket and ends the plan under the heading "If you adapt this lesson".